**Q: New to this repo. Which model and region did the riv2025 coding agent demo run on, and why do I see two branch names mentioned?**

As of 2026-02-26, the key configuration in the CLAUDE.md of the archived `riv2025-long-horizon-coding-agent-demo` repository listed these values:

| Setting | Value |
|---|---|
| Model | `us.anthropic.claude-opus-4-6-v1` |
| Region | `us-east-1` |
| Execution role | `claude-code-agentcore-role` |
| Working branch | `kb/improved-harness` |
| Agent output branch | `agent-runtime` |

The two branches hold different things. `kb/improved-harness` was the working branch for the harness code, while `agent-runtime` is where the agent commits the app that it generates. The execution role is the IAM role that the AgentCore container runs as.